A release manager wants pull requests blocked whenever a change makes the team's Claude Code plugin behave worse. Today a reviewer tries a few prompts by hand before merging.

`claude plugin eval` (v2.1.269 or later) runs the plugin's test cases, scores them and returns an exit code that CI can act on:

```bash
claude plugin eval . \
  --trust-plugin \
  --json results.json \
  --threshold 0.8 \
  --model claude-sonnet-5 \
  --judge-model claude-haiku-4-5 \
  --no-publish \
  --max-cost-usd 20
```

`--trust-plugin` skips the first-run trust prompt and suits a plugin she would run herself. The two model options pin the tested agent and the judge so scores stay comparable. `--no-publish` keeps the HTML report local, and `--max-cost-usd` sets a ceiling on the list-price cost estimate. The job archives `results.json` and fails the build on the exit code; any case under 0.8 produces exit 1.